**Widest list and common core: two ways to read model support for the SDK toolsets**

Model support for the browser and computer use SDK toolsets, the Python and TypeScript classes that let Claude act in a browser or on a desktop, can be described by an upper and a lower bound. The toolsets are in beta on every platform that supports them, through the Messages API.

The upper bound is the Claude API's list of 14 models. By family, it holds three Claude Fable versions (5.2, 5.1 and 5), three Claude Mythos versions (5.2, 5.1 and 5), four Claude Opus versions (5.6, 5.5, 5 and 4.8), three Claude Sonnet versions (5.6, 5.5 and 5) and Claude Haiku 5.5. Three other offerings have the identical list: Claude Models on Google Cloud (Anthropic managed), Claude Models on Google Cloud (Google managed) and Microsoft Foundry (hosted on Anthropic).

The lower bound is what remains after Amazon Bedrock, Claude Platform on AWS and Microsoft Foundry (hosted on Azure) are taken into account, since each lists only part of the 14. Six models appear everywhere: Claude Opus 5.5, Claude Opus 5, Claude Opus 4.8, Claude Sonnet 5.5, Claude Sonnet 5 and Claude Haiku 5.5.

The eight models between the bounds are all three Fable versions, all three Mythos versions, Claude Opus 5.6 and Claude Sonnet 5.6. Each is missing from at least one platform. An author publishing a browser agent for users on unknown clouds can therefore name any of the six as supported throughout, while an application that runs only on the Claude API can choose among all 14.